The skill-development skill in the plugin-dev plugin uses three example skills to show how to plan a skill's bundled resources. For a `pdf-editor` skill, rotating a PDF means rewriting the same code each time, so it suggests a script, `scripts/rotate_pdf.py`. For a `frontend-webapp-builder` skill, the same HTML/React boilerplate is needed each time, so it suggests an asset, `assets/hello-world/`. For a `big-query` skill, table schemas and relationships are rediscovered each time, so it suggests a reference, `references/schema.md`.